A nonprofit's grant-writing staff share a claude.ai Team plan. The volunteer who looks after their spreadsheets estimates an afternoon's work to pull usage figures automatically from `/v1/organizations/usage_report/messages` and cost figures from `/v1/organizations/cost_report`.

The estimate fails on access rather than effort. Those two paths make up the legacy Usage and Cost API, both are Admin API endpoints, and the Admin API isn't available to organizations on the claude.ai Team plan. No script written against them will report on the Team plan organization.

The legacy Usage and Cost API is supported for Claude Console organizations. If the nonprofit also has a Claude Console organization, for example to run a donor-letter tool on the Claude API, it can use the Admin API with that organization.